**A thread hit the cap, yet the session says `requires_action`. Is that a bug?**

*I saw a thread in my Claude Managed Agents session pause with `budget_reached`, so I expected the same status on the session. Meanwhile another thread is asking me to approve a tool call, and I'm nervous that approving will be refused or run up more model spend.*

It isn't a bug. When one thread is paused at the budget cap and another is waiting on a tool ask, the session-level `stop_reason` is `requires_action` and not `budget_reached`. Answer the ask as you normally would, with `user.tool_confirmation` for an approval or `user.custom_tool_result` for a custom tool's output. Settling the ask triggers no model request. It also doesn't lift the cap: the paused work resumes once you raise or remove the budget.